The median time between a vulnerability's disclosure and a verified fix in production is how Anthropic's Michael Moore suggests measuring a patching project. A second number, the share of repositories with a required review by an AI agent and a current threat model, is his measure for the security review project. Both metrics appear in his December 18, 2026 article "Seven security projects for defenders to start now."